File loading is the step in which the Claude API copies the files of each Agent Skill listed in a Messages request's `container` into the code execution container. The destination follows the pattern `/skills/{skill-name}/`. For Anthropic's PowerPoint Skill the name is `pptx`, which gives `/skills/pptx/`. For a custom Skill it is the `name` from the `SKILL.md` frontmatter. The `skill_01...` ID used in the request is not the directory name.